**Loop in Claude Code**

Loop is a Claude Code feature that runs a prompt on an interval between turns. The interval can be fixed or self-paced. Its use is polling something external, like a CI run or a deploy, and acting when the state changes. Along with goal, which sets a completion condition, loop is one of the two ways to let Claude run more autonomously instead of under hands-on watching and correcting.